The system prompt is where a Messages API request can ask Claude for progress updates, the short notes between tool calls that an app shows as a status line. An instruction can request one ahead of every call. In a Python request to `claude-opus-5-5`, it accompanies the beta display setting:

```python
thinking={"type": "adaptive", "display": "updates"},
betas=["thinking-display-updates-2026-08-18"],
system="Before each tool call, say what you found and what comes next.",
```

Claude Opus 5.5 can still skip an update.